An indie game studio is moving off its old build system. The lead engineer needs to see every grant that lets the old system's tokens act on Claude Platform, then retire those grants from a script.

Those grants are Workload Identity Federation (WIF) federation rules, each binding an issuer (a registered OIDC identity provider, `fdis_...`) to a service account (a non-human identity). In the Python SDK, the Admin API's `client.organization.federation.rules.list()` returns the rules, and the optional `issuer_id` narrows them to one provider. Calling `archive` with a rule ID (`fdrl_...`) retires that rule and returns it with `id` and `archived_at`. The client needs an `org:admin` OAuth token, which it reads from `ANTHROPIC_AUTH_TOKEN`.

```python
client = anthropic.Anthropic()

rules = client.organization.federation.rules.list(
    issuer_id="fdis_01ABCDEFabcdef0123456789XY"
)
for rule in rules:
    print(f"{rule.id}: {rule.name}")

rule = client.organization.federation.rules.archive("fdrl_01ABCDEFabcdef0123456789XY")
print(f"id: {rule.id}")
print(f"archived_at: {rule.archived_at}")
```